An advertising agency needs to change today which team can use its campaign-brief plugin. Its Claude Enterprise administrators hesitate, because the agency's customer-managed encryption key, the key that it controls itself, is unavailable and plugin uploads have been failing with `400` errors.

They do not need to wait. In the Plugins API, installation settings control who can use an organization-owned plugin, and they work normally while the key is unavailable. The administrators can read the settings, set one for the whole organization or for one group, and remove either kind:

```
GET    /v1/organizations/plugins/{plugin_id}/installation_settings
POST   /v1/organizations/plugins/{plugin_id}/installation_settings/{target}
DELETE /v1/organizations/plugins/{plugin_id}/installation_settings/{target}
```

These calls require an Enterprise Admin API key. The `GET` accepts the `read:plugins` scope, while `POST` and `DELETE` accept `write:plugins`. Uploads, archive downloads, and served-version changes are the operations that remain blocked until the encryption key is restored.